**`run_start` in the MongoDB Atlas fraud-review example**

`run_start` is a timestamp captured just before the Claude Managed Agents run begins in the Claude Cookbook's MongoDB Atlas fraud-review example, written in Python with `pymongo`. The `transaction_decisions` and `audit_events` collections are append-only, so the read-back uses `run_start` as a lower bound to select only this run's documents. Decisions are filtered on `created_at` and audit events on `timestamp`.

```python
run_start = datetime.now(UTC)
# ... run the session ...
decisions = list(db["transaction_decisions"].find({"created_at": {"$gte": run_start}}, {"_id": 0}))
audits = list(db["audit_events"].find({"timestamp": {"$gte": run_start}}, {"_id": 0}))
```